Redirect URI(s), required scopes and app information are the three items a developer configures when registering an app that will act for individual Zoom users. The configuration happens in the Zoom App Marketplace after clicking **Develop**, then **Build App**, and choosing the **OAuth** app type. The Authentication Guide in the Zoom plugin for Claude lists these actions under "Create OAuth App", the opening step of User OAuth 2.0.